**I always thought a workspace was an access boundary. Is that still true on Claude Models on Google Cloud (Anthropic managed)?**

Not within one Google Cloud project. Workspaces there keep resources apart from each other, but they place no limit on who can read, use or manage those resources, because IAM (identity and access management) roles are granted on the project as a whole. The boundary you can rely on is the project: anything that certain people or services must not reach belongs in a separate one.

Plan for the extra work. Every project has an Anthropic organization of its own, so you go through the account setup again in each new project, beginning at step 2, where you enable the services.